**Credentials and paths inside reported URLs reach Claude**

A password or username embedded in a URL, the path of a `file:` URL, and the payload of a `data:` URL are all visible to Claude if a browser driver reports them. The cap is 4,096 characters per URL, and besides that cut, the URL only has its ends trimmed and its control characters, line breaks included, turned into spaces. No parsing happens. This is how the beta browser toolset in the Anthropic Python and TypeScript SDKs treats each tab's URL, each download's URL, and the URL from `navigate`.